**Date range and sort direction for one chat's messages**

*Compliance API, messages in a single claude.ai chat. Can I filter by time? Newest first?*

Yes to both. Get chat messages, the Compliance API endpoint that returns one Claude Enterprise chat's content, takes range bounds on two timestamps: `created_at.*` and `updated_at.*`. Replace the asterisk with one of four suffixes, `gt`, `gte`, `lt` or `lte`. Direction is set by the `order` parameter, whose values are `asc` and `desc`. The request below combines a lower bound, an upper bound and descending order, using a Compliance Access Key with `read:compliance_user_data`:

```bash
curl --fail-with-body -sS -G \
  "https://api.anthropic.com/v1/compliance/apps/chats/claude_chat_01H5CWunD7RpVJ5bHa8RCkja/messages" \
  -H "x-api-key: $ANTHROPIC_COMPLIANCE_ACCESS_KEY" \
  -H "anthropic-version: 2026-10-21" \
  --data-urlencode "created_at.gte=2026-04-10T00:00:00Z" \
  --data-urlencode "created_at.lt=2026-04-11T00:00:00Z" \
  --data-urlencode "order=desc"
```